Readability and consistency are criteria for Claude's legal summaries that each carry a condition. Readability asks for clear, easy-to-understand text, and if the audience is not made up of legal experts, it also rules out legal jargon that could confuse them. Consistency applies when multiple documents are summarized, and it asks for the same structure and approach in each summary.